A finance director named Tomas launched an AI rollout with a quiz showing his accountants everything they didn't yet understand about the tools. Afterward, most of them barely touched the software.

Claude Academy's tutorial "Building AI-fluent organizations" describes this pattern. People get cautious when a rollout focuses on what they don't know yet. They experiment and explore when it builds on what they already do well and applies those strengths to new tools. The tutorial also reports that when Anthropic asked people what they hoped for with AI, professional excellence topped the list.

For a second attempt, Tomas can start from his team's existing strengths. An accountant who is good at spotting a reconciliation error, for example, can be invited to bring that judgment to an AI tool, which connects the rollout to doing the job excellently.